Session threads are where subagents work in Claude Managed Agents (beta). Each subagent, meaning an agent that the session's agent delegates a task to, gets a thread of its own, and you can list and stream these threads. A subagent's thread remains available until you archive it, which lets the delegating agent send further messages after a report arrives. Under this approach the delegating agent itself determines the next step.